# Worked example: finding the minimum SDK version for an operations dashboard

A team plans a dashboard for agents built with the Claude Agent SDK for TypeScript and wants the lowest version that supports every panel. The method is to find the release that introduced each feature and take the highest number.

**History panel.** It lists past sessions page by page and opens a detail view. `listSessions()` appeared in 0.2.53, but its `offset` option for pagination and the single-session lookup `getSessionInfo(sessionId, opts?)` both came in 0.2.75. Requirement: 0.2.75.

**Live task panel.** A row is created on `task_started` (0.2.45), the system message emitted when a subagent task is registered. It updates from `task_progress` events (0.2.51), which give cumulative usage metrics, tool counts and duration for background agents. It links back to the originating tool call through `tool_use_id` on `task_notification` events (0.2.47). Requirement: 0.2.51.

**Model panel.** It shows `supportsEffort`, `supportedEffortLevels` and `supportsAdaptiveThinking` (0.2.49), `supportsFastMode` on `ModelInfo` (0.2.69), and the runtime-resolved `model` and `effort` from the `applied` section of `getSettings()` (0.2.72). Requirement: 0.2.72.

**Settings panel.** It records the `ConfigChange` hook event (0.2.49), which fires when configuration files change mid-session and allows optional blocking of the change. Requirement: 0.2.49.

**Retry panel.** It displays attempt count, max retries, delay and error status from the `api_retry` system messages emitted when transient API errors are retried. Requirement: 0.2.77.

The highest figure is 0.2.77, so that is the floor for the full dashboard. Dropping the retry panel would lower it to 0.2.75.